One connection string is enough for the heartbeat of a self-hosted Claude Managed Agents server on `store.backend: postgres`, because the server's own upkeep connections use `store.database_url` by default. If you want those upkeep connections to reach PostgreSQL through a different connection string than the main one, provide it in `store.control_database_url`. In the environment, the same setting is called `CMA_STORE__CONTROL_DATABASE_URL`.